**First week with Claude and Java. How do I make it try a few more times before throwing?**

Call `maxRetries` when you build the client. The Anthropic Java SDK retries certain errors up to two times by default, and the number that you pass replaces that default.

```java
import com.anthropic.client.AnthropicClient;
import com.anthropic.client.okhttp.AnthropicOkHttpClient;

AnthropicClient client = AnthropicOkHttpClient.builder()
    .fromEnv()
    .maxRetries(4)
    .build();
```

The value counts retries, not total attempts: the default of two retries means three attempts in all. Raising it changes how many times the SDK tries, and the retried error types remain connection errors and timeouts, 408, 409, 429 and 5xx responses. A response with an `x-should-retry` header of `true` or `false` is handled according to that header instead of its status.